Denylisting, in the MCP connector beta for the Claude Messages API, leaves a Model Context Protocol (MCP) server's tools enabled by default and switches off the unwanted ones by name. Each of those gets `enabled: false` in the `configs` object of the `mcp_toolset`, and no `default_config` is needed. Denylisting write or destructive tools is recommended for read-only assistants, and for cases where a human confirmation step should come before state changes.

```json
{
  "type": "mcp_toolset",
  "mcp_server_name": "google-calendar-mcp",
  "configs": {
    "delete_all_events": {
      "enabled": false
    },
    "share_calendar_publicly": {
      "enabled": false
    }
  }
}
```